**A live activity feed for a Claude Fable 5 agent**

To fill an activity feed, a developer can receive the brief progress notes that Claude Fable 5, Claude Mythos 5.1, and Claude Fable 5.1 produce between tool calls. They arrive as text, in no more than one `thinking` block ahead of a tool call, while the reasoning itself has an empty `thinking` field just as with `"omitted"`. This September 1, 2026 beta needs the `thinking-display-updates-2026-08-18` header and `thinking.display` set to `"updates"`.